# Decision guide: Keep connected or Not now?

Claude Desktop on macOS 14 or later can detect that a folder connected to a cloud session was renamed or moved, and it offers two buttons: **Keep connected** and **Not now**. Sessions that Anthropic hosts need Claude Desktop 6.6395.0 or later for this prompt, and sessions on an organization's own servers need a newer version.

**You renamed or moved the folder, or asked Claude to.** If both displayed locations match what you expect, **Keep connected** lets that one session work at the new location. It does not bring along permission to delete files.

**You don't recognize the change.** Click **Not now**. Claude itself can rename and move folders that sit inside the folders you have connected, so a change you neither made nor requested should be declined.

**You want to decide later.** **Not now** can be reversed. The session stops using the folder until you connect it again, and Claude Desktop can raise the question again after a restart of the app.

**You are about to step away.** An unanswered prompt closes after 10 minutes, and the session then stays without the folder. Answer before leaving if the work depends on those files.

**You reach for the keyboard.** No key accepts the prompt, since the answer is given by clicking a button.

| Action | Result |
|---|---|
| Press Return | Nothing happens |
| Press Escape | Same as **Not now** |
| Wait 10 minutes | Prompt closes, folder stays unavailable to the session |